**Decision guide: does the Make plugin for Claude match your task?**

The questions below compare a task with what the Claude marketplace listing for the Make plugin says the plugin does.

**Does the work repeat?** The plugin starts from recurring work, meaning work you notice coming up again while using Claude. It converts that work into Make automations and AI Agents.

**Should the result continue running?** Automations and AI Agents created this way keep running in the cloud, according to the listing, so the plugin suits work that you want to carry on after you have set it up.

**Which Claude product do you use?** The listing says you can build, run, and manage the automations and agents from Claude Chat, Cowork, or Claude Code. If you work in one of those three, it is a named starting point.

**Does the task depend on other apps or data?** What you build is described as "connected to the apps and data they need," where "they" refers to the automations and AI Agents.

**Will you want to review or revise it later?** The listing states that everything remains visible in Make's visual landscape. You can inspect what was built and change it at any time.

A task that recurs, should keep running in the cloud, relies on apps and data, and may need later changes fits the plugin's stated purpose. The listing is at claude.com/marketplace/plugins/make.